`cmek_key_disabled` and `cmek_key_network_blocked` are two HTTP 400 codes that the Claude Messages API (`POST /v1/messages`) returns for trouble with a workspace's customer-managed encryption key. The first, `cmek_key_disabled`, means the key is disabled or revoked; re-enable it, then retry. The second, `cmek_key_network_blocked`, means the key management service's network access controls blocked the request to the key, and the key itself may be healthy.